MCP Apps is an extension to the Model Context Protocol (MCP), listed in specification version 2026-07-28, that provides interactive UI elements rendered inline within conversations. Charts, forms and video players are examples of such elements. MCP Apps is opt-in like every MCP extension and requires explicit support from client and server alike; clients declare capabilities on each request, and servers declare theirs in the `server/discover` result.